A solo developer is wiring a wedding-venue booking site to an agent server that she hosts. She wants Claude to draft the connection code and walk her through configuration, so she has been typing out descriptions of the server from memory at the start of each chat.

Self-hosted Claude Managed Agents, the option where you run the service and the sandboxes on your own infrastructure, includes a better starting point. Each release's archive contains `operator-guide.md`, an operator guide for that version. She should take the file from the archive of the release that she installed and have Claude read it before she asks for help. The guide is there so that Claude can help with three jobs: configuring the server, running the server, and writing code that connects to it. After she installs a later release, that release's archive has its own guide.